**Q: I added a few `print()` lines to debug my Python MCP server, which runs over STDIO, and now it's broken. How can a print statement do that?**

`print()` writes to standard output (stdout) by default, and a STDIO-based Model Context Protocol (MCP) server must never write to stdout. Your debug text corrupts the protocol's JSON-RPC messages, and that breaks the server.

Keep `print()` out of a STDIO server entirely. Send diagnostics through Python's standard `logging` module, which writes to stderr:

```python
import logging

logger = logging.getLogger(__name__)

# Bad (STDIO)
print("Processing request")

# Good (STDIO)
logger.info("Processing request")  # writes to stderr
```

The ban applies to STDIO-based servers. HTTP-based MCP servers can log to standard output safely.